**Extending what Claude can do in the desktop app**

Farah runs a small agency that builds websites for restaurants. Claude handles her everyday coding well, but she keeps wishing it came with more ready-made workflows and helpers, and she has no time to build each one from scratch.

Plugins are the feature to look at in Claude Code Desktop, the Code tab of the Claude desktop app. Installing a plugin adds capabilities to Claude Code: skills, agents, MCP servers, and more. Skills are reusable prompts that can be invoked whenever they are needed, such as code review checklists or deployment steps. To browse plugin skills, she types `/` in the prompt box or clicks **+** → **Slash commands**, where they are listed together with built-in commands and custom skills. Using the Code tab requires a Pro, Max, Ultra, Team, or Enterprise subscription.